The Moneytree plugin for Claude is meant, by its marketplace listing's account, to help users "Keep sight of the whole picture" of their finances. The listing frames this as never missing the small things. Its example is a subscription that quietly gets more expensive over time.